When a conversation in the new unified Claude experience on an Enterprise plan moves into a cloud session, that session can emit events just like any other cloud session, limited by default to metadata. The events are sent only if the organization has set up OpenTelemetry (OTEL) export in Organization settings. Although this export works with Chat and Cowork unified, the option that Anthropic recommends is the Compliance API.